**I'm assuming the Spanner plugin in the Claude Marketplace is a bundle of several hosted tools. Is that right?**

No, that's mistaken on both counts. The Spanner plugin, which lets you connect to and interact with Spanner data using natural language, lists exactly one item under "What's included": a connector, also named Spanner. That connector is labeled "Runs on your computer," so it operates on your own machine. When you add the plugin to Claude, this single local Spanner connector is the component you get.